A follow-up prompt to Claude can reframe the executive summary of a proposal deck around the client's goals. For example: "Rewrite the executive summary to lead with the three challenges from the discovery notes, then show how we address each one. Use the same terms their RFP uses for their goals, and keep it to four bullet points." RFP here means the client's request for proposal.